# How to share and unshare a legacy chat artifact on Claude Team and Enterprise plans

A legacy artifact is an artifact that was made in a Claude chat and that offers "Share & copy link" on Team and Enterprise plans. These steps apply to those two plans. On Free, Pro, Max, and Ultra plans, legacy artifacts show "Publish" instead.

## Before you share

Look through the chat where the artifact was made. Sharing a chat artifact gives viewers more than the artifact itself: they also get access to that chat's attachments and files. Check for sensitive documents first, because anything you attached while working goes along with the link.

## Create the link

1. Open the artifact you want to share.
2. Click "Share."
3. Click "Share & copy link."
4. Send the link to your colleagues.

The audience for this link is limited to users in your organization, and each of them has to be signed in with their Team or Enterprise account. When the artifact was made in a project, they need access to that project as well.

## Turn sharing off

1. Click "Share" in the upper right corner of the artifact.
2. When the Artifact shared modal appears, click "Unshare."

Only the creator of a legacy artifact can unshare it, and the artifact can't be transferred to someone else. If the creator has left the organization, you can add that person back with the same email address so that they can unshare it. Enterprise plans have a second option, which is to permanently delete the chat the artifact was made in through the Compliance API.